Projects is a Claude Code feature built around a single conversation. In that conversation, Claude coordinates many cloud sessions that together cover a body of work, and it reports back on them. A cloud session is a Claude Code session that runs in the cloud, like the ones started from the browser at claude.ai/code.